**Q: I'm new to Anthropic's Terraform provider. Is there a way to tell my organization "trust tokens from this outside login system" in code?**

Yes, that is the job of the `anthropic_federation_issuer` resource. It registers an external OpenID Connect (OIDC) identity provider, recording it as one that your Anthropic organization trusts for the RFC 7523 jwt-bearer grant, in which a JSON Web Token (JWT) from that provider is presented as an assertion in a token exchange.

The resource belongs to the Anthropic Terraform provider, which `terraform init` installs for any configuration that uses `source = "anthropics/anthropic"`, the only official source address. The provider is in public beta, so breaking changes may require updates to your configuration.